Three weeks before launch, the solo developer of a wedding speech writer assumes she needs a duplicate setup to check that customers can pay for Claude from their own accounts.

The duplicate is optional. With Linked billing, a beta feature of the Claude API that charges a product's Claude usage to the customer's Claude organization, the product is registered as an OAuth app in the Claude Console. Every new app starts in testing, so she can try linking on the production app with its test users.

She can also register a separate app for testing. That app has its own connections, test users, status, and operator service account, the non-human account that bills linked customers. The service account can't be the operator of another app, so she would create a new one. A connection works only with the app that was linked, so test connections stay with the test app.